# Code review: an hourly usage query

A teammate wants an hour-by-hour feed for two Claude models from the Usage and Cost Analytics API, which is in beta on Claude Platform. The submitted request is:

```text
GET /v1/organizations/analytics/usage?starting_at=2026-09-01T00:00:00Z&ending_at=2026-09-02T00:00:00Z&models[]=claude-opus-5-6&models[]=claude-sonet-5
```

**Comment 1: the filter syntax is right.** List filters use bracket notation and repeat once for each value, up to 100 values. The two `models[]` entries combine with OR, so usage of either model matches. A different filter added later would combine with this one using AND.

**Comment 2: `claude-sonet-5` is a typo.** The API accepts it without complaint and matches nothing for it, so `claude-sonnet-5` traffic would silently drop out of the numbers.

**Comment 3: this returns one row.** A filter works with or without grouping, and it doesn't split the output. With no `group_by[]` and no `time_bucket_width`, the response is a single total for the day. Each row represents one combination of grouped dimensions, so separate figures per model require `group_by[]=model`. Most groupable dimensions come with a matching list filter, as `model` does with `models[]`.

**Comment 4: a time series takes two parameters.** Set `time_bucket_width=1h` and `order_by=time`. Rows then arrive one bucket after another, with the largest rows first in each. The default puts the newest hour at the top, and this feed wants the oldest first, so add `order=asc`.

The revised request:

```text
GET /v1/organizations/analytics/usage?starting_at=2026-09-01T00:00:00Z&ending_at=2026-09-02T00:00:00Z&models[]=claude-opus-5-6&models[]=claude-sonnet-5&group_by[]=model&time_bucket_width=1h&order_by=time&order=asc
```